**From an empty folder to a measured listing in Claude**

Work on a Claude integration starts with a folder and a manifest that references any MCP server in use. Skills come next, followed by the MCP server itself when product or data access is needed. Interactive UI built with MCP Apps may follow, though it can be skipped. The developer then tries everything in Claude, submits to Anthropic's directory and keeps the listing maintained, and finally checks whether people use the result. These ordered stages make up the seven-step process for building and publishing a Claude plugin.